# Design Note: Context and Actions in an MCP Travel Assistant

This note records how a travel-planning AI application uses Model Context Protocol (MCP) servers, separating the information it gathers from the actions it takes.

## Gathering context with resources

MCP resources offer structured access to information held in files, APIs, databases or any other source. The application retrieves them and provides them to the model as context. The assistant uses both discovery patterns:

- **Direct resources** (fixed URIs for specific data): `calendar://events/2027-06` for June 2027 availability and `travel://past-trips/spain-2023` for an earlier itinerary.
- **Resource templates** (parameterized URIs for flexible queries): `travel://activities/{city}/{category}`, which becomes `travel://activities/Barcelona/museums` when the user asks about Barcelona's museums.

Processing is the application's decision, because it accesses the data directly. The options are to select relevant portions, to search with embeddings or keywords, or to send everything to the model. This design passes the calendar data through raw and runs a keyword search over past trips to select a subset.

## Taking action with tools

MCP tools, such as `searchFlights`, `createCalendarEvent` and `sendEmail`, are model-controlled. Deciding when to call one is up to the model, and sending the call to the server is up to the application. MCP puts emphasis on human oversight, and applications can implement it in several ways. This design adopts four:

| Mechanism | Use in the assistant |
| - | - |
| Tool list in the UI | The user chooses whether `sendEmail` is available in a given interaction |
| Approval dialog | An individual `createCalendarEvent` execution waits for the user's approval |
| Permission settings | The user can pre-approve a safe operation such as `searchFlights` |
| Activity log | All tool executions appear with their results |